The `get_weather` example in the tool-design reference of the `build-mcp-server` skill (`mcp-server-dev` plugin, anthropics/claude-plugins-official) shows how an MCP (Model Context Protocol) tool declares typed output in TypeScript. Inside `server.registerTool(...)`, an `outputSchema` of Zod fields sits beside `inputSchema`. The handler returns the data twice: serialized in a text block under `content`, and as the object itself under `structuredContent`.

```typescript
server.registerTool("get_weather", {
  description: "Get current weather",
  inputSchema: { city: z.string() },
  outputSchema: { temp: z.number(), conditions: z.string() },
}, async ({ city }) => {
  const data = await fetchWeather(city);
  return {
    content: [{ type: "text", text: JSON.stringify(data) }],  // backward compat
    structuredContent: data,                                    // typed output
  };
});
```